**I was told that project tags in Claude Enterprise have to be clicked in one project at a time in claude.ai. With hundreds of projects that's a nonstarter. True?**

No. Your own systems can set project tags through the Admin API. A project tag is a label on a claude.ai project, such as `team` set to `research`, and the feature is in beta for Claude Enterprise organizations.

Setting them programmatically suits two situations. One is yours: there are too many projects to tag by hand in claude.ai. The other is an organization that keeps its codes in another system and wants claude.ai to match it. The category itself, called the tag key, is still created by an organization owner in claude.ai. Your system then sets each project's values.